Some applications on the Claude API accumulate old tool results or old thinking blocks and want them cleared according to a rule, with no summary written in their place. Compaction (beta) is not the tool for that job, because it works by summarizing older turns. The feature that performs rule-based clearing of this content is called context editing.